After an acquisition, Priyanka resumes the purchased company's stored agent conversations on Claude Haiku 5.5 using her own company's API account. No request fails, yet the first reply in a resumed conversation is often slower and uses more tokens. She searches her error logs and finds nothing.

The stored conversations include thinking blocks, Claude's encrypted reasoning records, created by the other account. On Claude Mythos 5.2, Claude Fable 5.2, Claude Sonnet 5.5, and Claude Haiku 5.5, when a request includes thinking from an account that isn't linked, the API drops that thinking and the request continues. It doesn't return an error. The next response may be slower and use more tokens, similar to a compaction, in which older turns are summarized.

Resuming from the creating account or a linked one avoids the drop. Accounts under one Claude Platform parent organization, AWS organization, or Google Cloud organization link automatically.